The release plan for a moving company's quoting software says "integrate once, freeze for two years." The integration in question lets customers approve the product with their Claude accounts, and the engineering manager wants to know whether a freeze is realistic.

It isn't a safe assumption. That approval runs on Claude Platform OAuth, which is a Beta Service, meaning prerelease software. During the beta, its endpoints, its parameters, and its behavior can all change, and it might not be suitable for production use. The manager should plan for someone to keep maintaining the integration and should decide whether a beta belongs in this release at all. The service is provided under the company's agreement with Anthropic, such as the Commercial Terms of Service, together with the Service Specific Terms, so both are worth reading before work starts.